Daily horoscopes in an astrology app used to be varied by nudging the model's randomness, with a hand-picked token cap on reasoning. Pointed at Claude Sonnet 5, those requests are rejected.

Two old controls are responsible. Manual `budget_tokens`, the fixed thinking allowance, is removed on Claude Sonnet 5. Non-default sampling parameters, the randomness controls, are rejected as well. The rule is stricter when the request carries this header:

```
anthropic-version: 2026-10-21
```

On API version `2026-10-21`, Claude Sonnet 5 rejects any sampling parameter value, so resetting one to its default is no fix. The developer should delete the sampling parameters and `budget_tokens` from the request and ask for variety in the prompt.

The `thinking` field can be dropped too. A Claude Sonnet 5 request that omits it runs adaptive thinking, and `effort` accepts `low`, `medium`, `high`, `xhigh` or `max`.